# Worked example: closing out week 17 on call with Claude Cowork

Priya is finishing a week as the platform team's on-call engineer and wants the incoming engineer to know about her pages, the customer-support (CS) escalations and the production deploys. She has Claude Cowork write the handoff brief.

She begins by dragging three files into the folder `Platform / Oncall / 2026-W17`: the template `handoff-template.md`, last week's brief `handoff-2026-W16.md`, and `runbook-index.md`. She points Cowork at the folder, and its name appears in the chat bar.

Then she pastes this prompt:

```
Write the on-call handoff for my shift. Cover pages and incident channels from the last 7 days, CS escalations from #support-escalations, and production deploys. For each, note status (resolved, monitoring, still open), the one-line cause if known, and what the next on-call should watch. Write it to the on-call folder and post it to #oncall.
```

Because her week was noisy and some issues are unresolved, she adds two lines before sending:

```
list any alert that fired more than 3 times so we can tune it
for anything still open, link the relevant runbook
```

The first addition gives her team a backlog of alerts to clean up inside the handoff itself. The second means that the next on-call engineer can reach the fix for an open item in one click.

Cowork reads the template from the working folder and writes both the brief and the watch-list back to that folder. As the prompt asked, the brief is also posted to #oncall.